New workflows in anthropics/claude-agent-sdk-python need a manual review, since the automated check recognizes only jobs that run the Claude Code action or mention `ANTHROPIC_FEDERATION_RULE_ID`. For those jobs, dropping the egress-firewall runner or auto permission mode causes a failure. So does a network allow list that is absent, has no entries, lacks `mode: enforce`, or includes a host containing `*`. The workflow that enforces these conditions is `.github/workflows/workflow-hardening.yml`.